A trailing `AssistantMessageParam` in a request built with the Anthropic C# SDK is a prefill: an assistant message placed at the end of the input. Several Claude model lines don't support it and return a 400. They are Fable 5/5.1/5.2, Mythos 5/5.1/5.2, Opus 4.6+, Sonnet 4.6+ and Claude Haiku 5.5. For these models the replacement is structured outputs, configured through `OutputConfig.Format`.